Working from home on a MacBook, Aiko asks Claude Code to run `gcloud`, and the command fails TLS verification inside the sandbox. A colleague suggests loosening the sandbox's network isolation, but Aiko has no intercepting proxy in her setup.

Her colleague means `sandbox.enableWeakerNetworkIsolation`. That Claude Code setting lets sandboxed macOS commands reach `com.apple.trustd.agent`, the system TLS trust service. It is meant for people who use `network.httpProxyPort` with a MITM proxy and a custom CA, and it opens a potential data exfiltration path through the trust service.

Since Aiko uses no MITM proxy, she should leave that key at its default of `false`. The fix for her case is the `excludedCommands` setting, where she lists the failing tools so that they run outside the sandbox. The same advice covers other Go-based tools such as `gh` and `terraform`.